Which Claude models can pick up a turn that stopped partway? The engineer behind a car-repair manual assistant asks this while choosing a cheaper model for quick lookups and a larger one for full procedures.

Resumable Messages, a Claude Platform beta (header `resumption-2026-10-08`) that resumes an unfinished turn with a token, supports fourteen models:

- Fable: `claude-fable-5-2`, `claude-fable-5-1`, `claude-fable-5`
- Mythos: `claude-mythos-5-2`, `claude-mythos-5-1`, `claude-mythos-5`
- Opus: `claude-opus-5-6`, `claude-opus-5-5`, `claude-opus-5`, `claude-opus-4-8`
- Sonnet: `claude-sonnet-5-6`, `claude-sonnet-5-5`, `claude-sonnet-5`
- Haiku: `claude-haiku-5-5`

The engineer could therefore use `claude-haiku-5-5` for lookups and `claude-opus-5-6` for long procedures, since both are on the list. The only Haiku model supported is `claude-haiku-5-5`, and `claude-opus-4-8` is the only supported model numbered below 5.